**A colleague told me DataHub's Claude plugin includes tools for proposals and lifecycle stages, not just direct edits. Is that so?**

Your colleague is right. DataHub's MCP server, listed in the Claude marketplace, has tools for both. For making proposals there are propose_create_glossary_term and propose_lifecycle_stage. For reviewing them there are list_pending_proposals and accept_or_reject_proposals. A fifth tool, list_lifecycle_stages, covers lifecycle stages themselves. These appear in the same tool list as the direct-editing tools, such as create_glossary_term and add_tags, so the server offers both a propose tool and a create tool for glossary terms.